**`JsonSerializer.SerializeToElement` in C# tool schemas**

`JsonSerializer.SerializeToElement` produces the `JsonElement` that describes one parameter of a tool built for the Claude C# SDK's tool runner, a beta helper that runs tools automatically. Each element is stored under the parameter's name in the `Properties` dictionary of the tool's `InputSchema`. Mandatory parameters are then named in `Required`, as `location` is here.

```csharp
InputSchema = new InputSchema
{
    Properties = new Dictionary<string, JsonElement>
    {
        ["location"] = JsonSerializer.SerializeToElement(
            new { type = "string", description = "The city and state, e.g. San Francisco, CA" }
        ),
    },
    Required = ["location"],
},
```